An authentication header for a remote MCP (Model Context Protocol) server can be labeled as mandatory and as secret at once. The sample `server.json` for ACME Analytics in the MCP Registry, which is in preview and may see breaking changes, does this for its `X-API-Key` header, declared under `headers` in a `remotes` entry. The two labels are the fields `"isRequired": true` and `"isSecret": true`:

```json
{
  "name": "X-API-Key",
  "description": "API key for authentication",
  "isRequired": true,
  "isSecret": true
}
```